**Which Vasara tools handle court decisions?**

Vasara, the Claude marketplace plugin for Lithuanian and EU legal research, includes these tools for case law:

- `get-court-case-by-case-number`
- `search-case-law`
- `search-specific-court-case-law`
- `search-echr-judgments`

The first matches the plugin's ability to look up a decision by its case number, and the other three are search tools. The case law that Vasara covers comes from the Constitutional Court, the Supreme Court, the Supreme Administrative Court, the CJEU (Court of Justice of the European Union) and the ECtHR (European Court of Human Rights).